**Q: I'm fairly new to credit and trying to figure out why my number is what it is. If I add the Intuit Credit Karma plugin to Claude, which parts of my score does it actually break down?**

The Intuit Credit Karma listing in the Claude marketplace says the plugin gives a breakdown of the key factors affecting your credit score, and it names six: payment history, credit utilization, credit age, credit mix, new credit inquiries, and total accounts. The listing introduces these with the word "including," so it offers them as the named factors within that breakdown. Its overall stated purpose is helping you understand your credit health.